**We run several Claude models on Amazon Bedrock, some recent and some older. Can I switch all of them to API version 2026-10-21 in one change?**

Only if every one of them is Claude 4.7 or later. On Amazon Bedrock, availability of API version `2026-10-21` depends on the model: Claude 4.7 and later models have it. For Claude models earlier than 4.7 on Bedrock, keep the API version that you use today.

With a mixed fleet, sort your Bedrock workloads by model before upgrading. Those on Claude 4.7 or later can move to `2026-10-21`, in line with Anthropic's recommendation to use the latest version whenever possible, and those on earlier models stay as they are.